**Removing a stored login with AWS credentials**

Hannah administers infrastructure for a retailer that reaches Claude through its Amazon Web Services account. She holds an access key, a secret key and a session token, and she needs to remove a stored login that an agent used.

On Claude Platform on AWS, the beta Delete a Credential endpoint is called on a regional host, with the request signed by SigV4, the AWS request-signing scheme:

```bash
curl https://aws-external-anthropic.$AWS_REGION.api.aws/v1/vaults/$VAULT_ID/credentials/$CREDENTIAL_ID \
    -X DELETE \
    -H 'anthropic-version: 2026-10-21' \
    -H 'anthropic-beta: managed-agents-2026-04-01' \
    --aws-sigv4 "aws:amz:$AWS_REGION:aws-external-anthropic" \
    --user "$AWS_ACCESS_KEY_ID:$AWS_SECRET_ACCESS_KEY" \
    -H "x-amz-security-token: $AWS_SESSION_TOKEN" \
    -H "anthropic-workspace-id: $ANTHROPIC_AWS_WORKSPACE_ID"
```

The region appears in both the hostname and the `--aws-sigv4` value. Her key pair goes in `--user`, the session token in `x-amz-security-token`, and the workspace in `anthropic-workspace-id`. The vault and credential IDs complete the path.